**Presenting summarized output from Claude Opus 5.6 to users**

Summaries of reasoning or progress from Claude Opus 5.6 differ from the words the model originally produced, which limits them to display purposes. To present them, walk through the Messages API response content from first to last, showing every `text` block and every `thinking` block that has content. Summaries are requested with the `display` field of `thinking`. Developers can also ask for progress updates in the prompt.